**Migration Notes: What Changes When a Messages API Integration Moves to Google Cloud**

Teams that already send Messages API requests keep most of their work when they adopt Claude Models on Google Cloud (Google managed). Google operates this offering inside Google Cloud's Agent Platform, and it is one of two Google Cloud offerings for Claude. Its request format is nearly identical to the Messages API, with two main differences.

| Concern | Hand-written cURL request | Anthropic client SDK |
| :-- | :-- | :-- |
| Model | The endpoint URL names it, so `model` stays out of the body. | You pass `model`, and the SDK moves it into the URL. |
| Version | `anthropic_version` is a body field and not a header. Use `vertex-2023-10-16` or API version `2026-10-21`. | The SDK sets it to the API version that it uses with the Claude API. |

SDK users therefore change the package and the client. The client is `AnthropicVertex`. TypeScript projects get it with `npm install @anthropic-ai/vertex-sdk`, and Python projects get it through the `vertex` extra:

```bash
pip install -U "anthropic[vertex]"
```

The migrated Python call looks like this:

```python
from anthropic import AnthropicVertex

client = AnthropicVertex(project_id="MY_PROJECT_ID", region="global")

message = client.messages.create(
    model="claude-opus-5-6",
    max_tokens=1024,
    messages=[{"role": "user", "content": "Hey Claude!"}],
)
print(message)
```

The constructor takes a Google Cloud project ID and a region, and `region="global"` selects the global endpoint. Authentication comes from Google's Application Default Credentials. Because this example calls Claude Opus 5.6, it returns a 403 error unless the project has data sharing turned on or zero data retention approved for that model.